**Can the MCP Governance Working Group rewrite its own charter, given that it looks after governance anyway?**

Not on its own authority. Updates to its charter follow the charter amendment process defined for all Model Context Protocol groups: a Lead or a Core Maintainer makes the proposal, and Core Maintainers approve it. Inside the Governance Working Group there is an earlier step, because an amendment proposal needs Working Group consensus first and Core Maintainer approval after that. The exception is editorial fixes, meaning typos, broken links and rewordings that do not change meaning, which may land autonomously. Every amendment is recorded in the charter's Changelog.